**Q: I assumed the workers in the Claude Cookbook's `FlexibleOrchestrator` see only their own slice of the job. Is that right?**

No. A worker, the LLM call that carries out one subtask, is prompted from a template that is handed the original task, its own subtask type and description, and any extra context. Step 2 of the Python `process()` method does this for each parsed task:

```python
worker_input = self._format_prompt(
    self.worker_prompt,
    original_task=task,
    task_type=task_info["type"],
    task_description=task_info["description"],
    **context,
)
worker_response = llm_call(worker_input, model=self.model)
worker_content = extract_xml(worker_response, "response")
```

The helper `llm_call` sends the filled prompt to Claude, and `extract_xml` keeps only what sits inside the `<response>` tags. Including the original task alongside the specific instructions is a deliberate design decision in the recipe, made to give workers better context.